A service control policy (SCP) is the account-wide way to apply the policy that blocks long-term Amazon Bedrock bearer tokens, the API keys that call Claude without AWS request signing. Attached as an SCP to a member account in AWS Organizations, the Deny policy blocks the long-term tokens of every IAM user in that account. Users created after the attachment are included.